**Q: Is it true the orchestrator in math-proof siege isn't even supposed to look at the workers' answers?**

That's right. The siege skill of the math-proof Claude Code plugin tells the orchestrating session, which runs the rounds and launches the sub-agents, not to read workers' answer files itself. It uses the shell check `test -s` to see whether an answer file exists, and the bookkeeping script, not the orchestrator, decides whether that answer is finished.

A related rule covers what reaches the judge, the sub-agent that evaluates the mathematics. The orchestrator must not summarize mathematics in its own words anywhere a judge will read it. The skill puts it as "pass files, not paraphrases."